During the handover of a new credential for an MCP tunnel in Claude Enterprise, the work splits between two people. The Owner sends the value through a secrets manager, as it is shown only one time, and does not revoke the previous credential yet. The person running the installs records when the new one expires, then moves each install off the previous one. The credential being handed over is the connect token, which the tunnel client reads at startup.